The `daily-production-report` skill in Anthropic's Claude for Manufacturing plugin reads maintenance work orders in progress through a CMMS (maintenance system) connector, with Limble as the worked example. If Limble isn't included or no CMMS connector is live, the skill calls the degradation minor: the report loses its "maintenance work orders in progress" line. Claude replaces the line from the maintenance export where one exists, or omits it and says so. A silently empty section is never left, because it reads as "no open maintenance" rather than "we could not see it."